The `properties` listing in a structured outputs schema sets the sequence in which Claude Mythos Preview and models at version 5.5 or lower write their output. Required and optional properties are treated alike for ordering: each appears in the position that the schema gives it. These models are allowed to skip an optional property, and the skip is final once a later property has been written, because there is no way back to the earlier one.